**Questions and Answers About the Eddie AI Plugin for Claude**

*What does a new account start with?*
The Claude marketplace listing for Eddie AI, a plugin for editing interview footage, states that new accounts get 500 free credits. It equates that amount with about two hours of imported footage.

*What if the shoot used several cameras or a separate audio recording?*
By the listing's account, Eddie syncs multicam footage, which is one scene captured by more than one camera, and it handles separate audio.

*Does Eddie log A-roll and B-roll?*
The listing says that both A-roll (primary footage) and B-roll (supplementary footage) are logged. A tool named `find_stock_broll` is also among those listed for the plugin.

*Which tools relate to edits and sequences?*
The listed names include `create_edit_result`, `create_video_sequence`, `append_to_edit`, `analyze_edit`, `delete_edit`, `crop_segments` and `animate_segments`.

*Which tools relate to export?*
The two listed export tools are `export_edit` and `export_selects`.

*Are there tools that fit none of those categories?*
Among the other names on the list are `detect_beats`, `build_document` and `create_recipe`. The listing names these tools but gives no description of their inputs or outputs.